To diagnose the proxy in an MCP tunnel stack for Claude Enterprise, start with the proxy's log, which holds its errors. Editing a setting is only part of a fix, because the change then has to be applied. Helm installs have one more place to look: when a new pod has trouble at startup, it writes those errors in a container named `check`. A tunnel from the research preview is covered once it runs release 3.0.0 or later.